**Q: How is the hooks file in plugin-dev's standard example plugin organized? I can't tell what nests inside what.**

In the sample `code-quality` plugin, from the plugin-dev plugin in anthropics/claude-plugins-official, the file is `hooks/hooks.json`. Its top-level keys are hook event names, here `PreToolUse` and `Stop`. Each event holds an array of entries, and each entry has a `matcher` and a `hooks` array. Every hook in that array has a `type`, then either a `prompt` or a `command`, and a `timeout`.

The `Stop` event shows the nesting:

```json
"Stop": [
  {
    "matcher": ".*",
    "hooks": [
      {
        "type": "command",
        "command": "bash ${CLAUDE_PLUGIN_ROOT}/hooks/scripts/validate-commit.sh",
        "timeout": 45
      }
    ]
  }
]
```

The `PreToolUse` event has the same shape, with `"type": "prompt"` and a `prompt` field in place of `command`.